**Q: Options for triggering the Claude for Manufacturing morning report?**

A: The plugin ships no scheduler and does not care which one you use. Any mechanism that starts a Claude session on a cadence works. Its scheduling document names three:

- **Claude Code's own scheduling**, where the customer runs Claude Code and that scheduling is available to them.
- **The operating system**, through cron, systemd timers or Task Scheduler, invoking Claude headlessly with a prompt like "run the morning production report for yesterday".
- **A person**, who asks for the report.

The plugin's job is to make all three produce the same output.